**Five memory problems a Claude Code review command checks**

Wasteful memory use can be made part of a repeatable code review by listing its forms in a saved prompt. One such list asks Claude to find entire datasets loaded when streaming is possible, large data structures kept in memory unnecessarily, excessive object instantiation in loops, missing garbage collection opportunities, and memory leaks or retained references. Those five items make up the "Memory Management" heading of `performance-optimization.md`, the sample Claude Code slash command that Anthropic published in its November 25, 2025 CLAUDE.md guide.